The `zoom-video-sdk-macos` skill belongs to the partner-built Zoom plugin, a Claude plugin kept in Anthropic's knowledge-work-plugins repository on GitHub at `partner-built/zoom-plugin/skills/video-sdk/macos/SKILL.md`. Its subject is the Zoom Video SDK for macOS native desktop apps. The skill's description says to use it when building custom macOS video sessions that involve native UI control, tokenized join, and desktop-oriented media/device workflows.